# Worked Example: Running `/commit-push-pr` from main

A developer has edited some files while on main, with part of the work staged and part unstaged. They type `/commit-push-pr`, a slash command from the commit-commands plugin in Anthropic's anthropics/claude-plugins-official repository. This example follows what the command's file specifies for that situation.

**Repository state.** The file's Context section uses inline shell commands, written as !`command`, to supply three things. The line with !`git status` gives the current status. The line with !`git diff HEAD` gives the diff, which includes the developer's staged and unstaged edits alike. The line with !`git branch --show-current` gives the current branch, which here is main.

**The work requested.** Because the branch is main, the first instruction applies, and Claude is told to do all four things:

1. Create a new branch.
2. Create a single commit with an appropriate message.
3. Push the branch to origin.
4. Create a pull request using `gh pr create`.

Had the developer been on a branch other than main, the condition on step 1 would not be met, leaving the commit, the push and the pull request.

**The tools listed.** The `allowed-tools` field in the file's frontmatter, its header block, names six Bash patterns:

```
Bash(git checkout --branch:*), Bash(git add:*), Bash(git status:*), Bash(git push:*), Bash(git commit:*), Bash(gh pr create:*)
```

**The form of the reply.** The command reminds Claude that it can call multiple tools in one response and says it "MUST do all of the above in a single message". Claude is also told not to use other tools, not to do anything else, and not to send text or messages besides those tool calls. For this developer, the requested reply is one message that holds only the calls for branching, committing, pushing and opening the pull request.